A developer who wants to shut down a self-hosted Claude Managed Agents development stack without losing agents, sessions or session files needs only to remove the containers. The PostgreSQL database and the session file volumes should stay where they are. In the Docker Compose stack, the command with that effect is the following one, issued from the terminal used for Compose rather than the one used for the `ant` CLI:

```bash
docker compose down --remove-orphans
```